The client priority order for MCP OAuth, as given in the auth reference of Anthropic's `build-mcp-server` skill, has four steps. Pre-registered credentials come first. Next is CIMD (Client ID Metadata Document), provided that the authorization server advertises `client_id_metadata_document_supported`. DCR (Dynamic Client Registration) follows, if the authorization server has a `registration_endpoint`. The last resort is prompting the user.